**`com.apple.Terminal` and `com.googlecode.iterm2`**

`com.apple.Terminal` is the bundle ID, or app identifier, of the built-in macOS Terminal, and `com.googlecode.iterm2` is the bundle ID of iTerm2. Either one replaces `<bundle-id>` in `tccutil reset Microphone <bundle-id>`, the command that resets a terminal's microphone permission so that Claude Code voice dictation can trigger a fresh macOS prompt. Use the one that matches the terminal in which you run Claude Code:

```
tccutil reset Microphone com.apple.Terminal
tccutil reset Microphone com.googlecode.iterm2
```